Sofia manages tooling for a fintech product team. Opus and Sonnet are fine with her in general, but she wants Opus 5.5 kept out, and she dreads tracking down each dated or provider-specific ID for it.

Claude Code's `deniedModels` managed setting, available in v2.1.283 or later, lists models to block:

```json
{
  "availableModels": ["opus", "sonnet"],
  "deniedModels": ["claude-opus-5-5"]
}
```

This permits Opus and Sonnet models and blocks Opus 5.5 in every spelling, including dated and provider-specific IDs. A listed model is blocked even when the `availableModels` allowlist permits it, and `deniedModels` also works with no allowlist at all. It stops only what its entries cover, so a release that no entry blocks stays permitted. Sofia places the key in managed settings and adds `requiredMinimumVersion`, because earlier Claude Code versions ignore `deniedModels`.